Underspecified or ambiguous prompts are a weaker way to direct Claude Opus 4.8 in coding work when their missing details are supplied progressively over multiple user turns. Relative to a well-specified task given upfront, this pattern tends to reduce token efficiency, and sometimes it reduces performance too. Claude Opus 4.8 reasons more after user turns, which is the primary reason its token usage tends to run higher in interactive settings. The alternative is a clear, accurate first turn covering the task, intent, and relevant constraints.